An invoicing assistant for small shops calls Claude on Amazon Bedrock (`bedrock-runtime`) through an SDK version pinned long ago. The team now wants each shop's requests attributed to it and wonders whether the pinned client is enough.

Attribution uses user profile IDs, which identify end customers on requests. The latest `AnthropicBedrock` client takes the ID the same way as the `bedrock-mantle` client from the same SDK package, where Python passes `user_profile_id` to `client.messages.create`. Other languages name it differently:

- C#: `AnthropicBedrockClient`
- Go: `bedrock.WithLoadDefaultConfig()`
- Java: `BedrockBackend`
- PHP: `Bedrock\Client`
- Ruby: `Anthropic::BedrockClient`
- Rust: `bedrock::Client`

An earlier version leaves requests unattributed unless the team adds the ID itself. Upgrading needs a check first, because some models need an earlier SDK version. If the assistant's model is one of them, the team stays pinned and adds the ID by hand.